To find out which Claude Code managed settings mode an organization is using, and how its RBAC (role-based access control) Groups are ordered, a single request to the Claude API is enough. Both pieces of information come from this call:

```
GET /v1/organizations/claude_code/managed_settings/configuration
```

In the Claude API's beta organization endpoints, this operation is named Get Claude Code Managed Settings Configuration.